**Confirm, or stay silent: what a client does before running a custom tool**

Picture an agent in Claude Managed Agents calling a custom tool that runs a test suite, with a Go client on the beta SDK handling the call. One call may need confirmation before the tests start. Another may have to be left alone entirely, with no execution and no result sent back. The client learns which case applies by first reading the event's `evaluated_permission`: `ask` means confirm before running, and `deny` means never run or answer.